**Our logs show the Agent Proxy contacting Anthropic about twice a minute. Is that telemetry?**

That timing matches the heartbeat. The self-hosted Agent Proxy for Claude Code sends one to the Anthropic API about every 30 seconds, with details such as a random ID and its version. The running proxy sends no telemetry.

Besides the heartbeat, it calls the Anthropic API on its own behalf for three tasks: getting short-lived tokens with its key, redeeming runners' and sessions' credentials for Anthropic tokens, and fetching the certificate authority (CA) certificate for the GitHub relay. The running proxy calls no other Anthropic address for itself.